A share source ID of 0 tells a Zoom Windows Meeting SDK app in Custom UI mode that sharing has stopped, and the app should respond by calling `Hide()`. A new ID calls for two calls instead, `SetShareSourceID(nShareSourceID)` and `Show()`. According to the Zoom plugin's Virtual Method Implementation Guide, the ID in both cases is the `nShareSourceID` parameter delivered by the callback `onSharingSourceNotification`.